**Q: I added a custom tool to my Claude Managed Agents agent, and now the session just sits there with `requires_action`. My self-hosted worker is up and running. What did I miss?**

Check whether the worker has that tool registered. A self-hosted sandbox worker responds only to tools registered with it, so declaring one on the agent is half the job. When a declared tool has no worker or client serving it, the session pauses with the `requires_action` stop reason, and it remains paused until something posts the result.

For a custom tool, that result is a `user.custom_tool_result` event matching the agent's `agent.custom_tool_use` event. Register the implementation with the SDK worker, `EnvironmentWorker` (Python, TypeScript or Go), under the same `name` you declared. Claude Managed Agents is in beta.